The `scope`, `encoding`, `params`, and `headers` keys under `inference.credentials.exchange` shape the request in which a self-hosted Claude Managed Agents server exchanges a signed assertion for a model gateway token. `scope` lists the requested scopes, separated by spaces. `encoding` is `form` by default, or `multipart`. `params` maps up to 16 extra request parameter names to values. `headers` maps extra header names to values, each quoted. The two maps are file only. All four apply only with `inference.credentials.supplier: oauth_exchange`.